**Sending review output to a file fails in a folder you haven't trusted**

Redirecting output to a file means standard output is no longer a terminal, so Claude Code has no way to ask whether you trust the folder. In an untrusted folder, a command such as `claude ultrareview --json > findings.json` therefore ends with exit code 1 and `Error: Workspace not trusted`, and no review begins. A standard input that isn't a terminal has the same effect. When working locally in a project folder, start `claude` there, accept the workspace trust dialog, and repeat the `claude ultrareview` command.